**Why roles may not alternate in an Inference hooks request**

An AI security server may find that `user` and `assistant` turns don't take strict turns, because Anthropic drops a turn completely when all of its blocks are excluded. Four things are always withheld: system prompts, tool definitions, Claude's hidden reasoning, and raw file bytes, the last of which only a file frame can carry. What remains is earlier turns, message text, tool calls with their results, and text extracted from attachments, up to the current model call. In Inference hooks, the Claude Enterprise-only verdict feature, this content is the transcript, delivered in the prompt frame's `messages`.